Section 7 of the NIH/FDA clinical trial protocol template in Anthropic's anthropics/healthcare GitHub repository is titled "Study Intervention Discontinuation and Participant Discontinuation/Withdrawal." The heading carries the instruction "No text is to be entered in this section; rather it should be included under the relevant subheadings below." Those subheadings include 7.1 Discontinuation of Study Intervention and 7.2 Participant Discontinuation/Withdrawal from the Study, and the protocol author writes the trial-specific content beneath them.